**Q: As I understand it, Mintlify's maintenance agent watches the repo and opens PRs when the docs fall behind the code. Correct?**

Yes. Mintlify's automated documentation maintenance agent, described in Anthropic's case study of the developer documentation platform, monitors code repositories and automatically generates pull requests when it detects drift, meaning a mismatch between code and docs. An example is an API endpoint that has changed while the documentation still references the old version. One Mintlify enterprise customer reported that 43 outdated code examples were identified and fixed in the first month alone. The case study says those issues would otherwise have gone unnoticed and could have generated support tickets.